**How to ask for an interface with Anthropic's Frontend Design plugin**

These steps follow the README of the Frontend Design plugin (`frontend-design`), which Anthropic keeps in its `claude-plugins-official` repository.

**Step 1: Describe the interface in ordinary language.** The plugin is used through natural-language requests. Its README offers three sample prompts:

```
"Create a dashboard for a music streaming app"
"Build a landing page for an AI security startup"
"Design a settings panel with dark mode"
```

Each sample is a single sentence. It opens with a verb, names a kind of interface (a dashboard, a landing page, a settings panel), and adds one piece of context, such as the product that the interface serves or a feature that it needs.

**Step 2: Leave the choice of skill to Claude.** None of the three samples mentions the plugin or its skill by name. The README says that "Claude automatically uses this skill for frontend work."

**Step 3: Turn to the cookbook for fuller prompting advice.** The README's usage notes are short, and it refers readers who want detailed guidance on prompting for high-quality frontend design to the Frontend Aesthetics Cookbook. That cookbook is a notebook stored in a different GitHub repository, anthropics/claude-cookbooks, at this path:

```
coding/prompting_for_frontend_aesthetics.ipynb
```